Clearing a rate is one of the reconfigure actions in the Claude for Manufacturing `onboarding` skill. A request such as "clear our rates" or "remove the labour rate" sets the named commercial rates to "not set". The change is made only after an explicit yes from the user. Claude is also told to say which lines each cleared rate will block from then on.